A novelist's worldbuilding notebook runs on `claude-opus-5-5`, with one message thread per manuscript. Its networking layer resends anything that times out, and its refusal handler posts only the latest message to the existing thread. Neither habit works for the discounted retry.

With fallback credit (beta, `fallback-credit-2026-07-01`), a refusal inside a message thread returns a single-use `fallback_credit_token`. A continue request can't redeem it. The retry has to be a request that creates a thread or one that uses no thread, and it must send the whole conversation together with the `system` and `tools` that were in effect.

Timeouts need caution as well. Such a failure can use up the token without saying so, and a single-use token that can't be used then gets a 400 error or the reason `expired`. The 5-minute lifetime from the refusal also applies.